The finding stage of a code-review harness is where Claude Opus 4.8 looks for bugs and lists them. A coverage-first prompt there tells the model to report every issue, uncertain or low-severity ones included, because "a separate verification step" will filter. That prompt is usable even when no second step actually exists, although taking confidence filtering out of the finding stage often helps. Where the harness does include separate verification, deduplication, or ranking, say explicitly that the model's job while finding is coverage rather than filtering.